A bakery's ordering assistant placed the same flour order twice. Ravi, who wrote the client, traced it to his own logic: when no reply arrived over a shaky network, the code simply sent the message again.

Model Context Protocol (MCP) version 2026-07-28 warns about this case. Clients invoke a server's tools with `tools/call`, and if the response to that request is lost, the tool may already have run. Calling it again can repeat its effects, which is how one order became two. A missing reply therefore does not prove that nothing happened. For tools that come from trusted servers, two annotations, `readOnlyHint` and `idempotentHint`, can help a client decide whether a retry is safe. Ravi removes the blanket resend and has his client consult those hints, relying on them only for servers he trusts.